**`OAuth token unavailable` and `JWT refresh failed: no OAuth token`**

`OAuth token unavailable` in a Claude Code `Remote Control disconnected` message means that Claude Code had no saved login token when the connection's credential came due for renewal. `JWT refresh failed: no OAuth token` means that Claude Code found no saved login token to renew with. The token in question is your saved claude.ai login, which Remote Control uses to renew its short-lived credentials.

```text
Remote Control disconnected — OAuth token unavailable — run /login to restore Remote Control
Remote Control disconnected — JWT refresh failed: no OAuth token — run /login
```